Custom connectors that point at the domain of a compromised MCP tunnel must be removed as part of the incident response in Claude Enterprise, and they get added again later with new URLs. This job belongs to an Owner or Primary Owner, and nothing needs doing when those connectors are already gone. The page for it is claude.ai/admin-settings/connectors, labeled **Organization settings > Connectors**.